**Q: I figured I'd need my hex codes and a logo file ready before branding my reports in Anthropic's Small Business plugin. Should I dig those up?**

You don't need them. The plugin's brand-style skill tells Claude never to ask an owner for hex codes, color pickers or file uploads. Its reasoning is that branding should cost one pasted link or one spoken sentence and nothing more, so a link to your website or a phrase like "forest green and cream" is enough. If you would rather not set a brand at all, "skip" is always an accepted answer, and it means your pages use the clean house default.